Releasing a Claude Code mod to the general public can happen in two ways. If the mod is listed in a marketplace you maintain, switch that marketplace's repository to public. Alternatively, submit the plugin to Anthropic's directory, keeping in mind that mods are accepted there only when they come from a Verified organization.